On his laptop, Arjun has a certificate file, and he wants to confirm that it is the same certificate registered for his team's Anthropic tunnel. He plans to hash the file and compare, but he needs to know what to hash and in what format.

The `anthropic_beta_tunnel_certificates` data source in the Anthropic Terraform provider returns a `fingerprint` string for each certificate in its `items` list. That value is the lowercase hex SHA-256 fingerprint of the certificate's DER encoding.

The definition gives Arjun three things to match. The algorithm is SHA-256, the input is the certificate in its DER encoding, and the result is written in lowercase hexadecimal. If his tool prints uppercase hex digits, he lowercases them before comparing the strings. He then looks through `items` for an entry whose `fingerprint` equals the value he computed.